**After a Zoom Phone call, our agents pick one of our own outcome labels and jot notes. What does the Zoom plugin for Claude suggest for getting that into our other systems?**

That matches the call disposition and notes pipeline, one of the Zoom Phone scenarios in the partner-built Zoom plugin in Anthropic's knowledge-work-plugins repository. A disposition is the label that records how a call turned out. The scenario names two events to work with: `zp-save-log-event` and `zp-notes-save-event`. An integration uses them to capture custom dispositions and then sync to third-party systems, meaning tools outside Zoom.